**When a repeat approval ends in `invalid_grant`, in which situations is unlink-then-relink the fix?**

Two repeat-approval situations in Linked billing (beta on Claude Platform) call for it. A repeat approval is one for a user profile that already has a connection to the customer's Claude organization.

The first is approving `billing:attribution offline_access` on a connection that already has those scopes. The code exchange returns `invalid_grant`, the connection is unchanged, and you unlink and relink if you want new OAuth tokens.

The second follows a scope change whose exchange failed with a 5xx response. You send the customer to approve the new scopes again, and if that exchange returns `invalid_grant`, you unlink them and have them link again. In this case, requests billed to the customer are refused until an exchange succeeds.